An architecture firm's specification checker fails on its largest projects in two different ways. One job with 130 attached files returned 400. Another, with few attachments but a huge payload, returned 413. Spreading the 130 files over several opening messages changed nothing.

These are two separate limits on creating a Claude Managed Agents (beta) session with `initial_events`, the list of events that seeds a session at creation:

| Condition | Status |
| --- | --- |
| More than 100 file-sourced `document` content blocks across the whole list | 400 |
| A request body over 32 MB | 413 |

The document count covers the entire list, which explains why splitting the files among several `user.message` events didn't help. Before calling create, the checker should total the file-sourced `document` blocks over all events, keep that number at 100 or below, and keep the request body within 32 MB.